**Q: When I re-enable a Claude API key, does the response say who made it and which workspace it's tied to? I'd like to know the shape before I write the logging.**

The example response of the Enable API Key endpoint (`POST /v1/organizations/api_keys/{api_key_id}/enable`, beta organization API) includes both. These are the relevant fields from it:

```json
{
  "created_by": {
    "id": "user_01WxYzAbCdEfGhJkMnPqRsTu",
    "type": "user"
  },
  "key_type": "user",
  "principal": {
    "type": "user_actor",
    "user_id": "user_01WxYzAbCdEfGhJkMnPqRsTu"
  },
  "scope": {
    "type": "workspace",
    "workspace_id": "wrkspc_01AbCdEfGhJkLmNpQrStUvWx"
  }
}
```

Watch the naming difference: `created_by` holds the user's ID under `id` with type `"user"`, while `principal` holds it under `user_id` with type `"user_actor"`. The workspace appears in `scope` as `workspace_id`. These values come from one example, a key whose `key_type` is `"user"`.